**`ant apply` expects the file to be the only route for changes**

`ant apply` manages a Claude Managed Agents (beta) agent from a file that defines it. The command refuses to run the next time if the agent was updated by other means, for example through an SDK call such as `client.beta.agents.update()` in Python. To change the model of an agent under its management, edit the `model` object in the agent's file so that it holds the new model's ID and each setting you want, such as `effort` or `inference_geo`, and then apply the file.